Two conditions keep `slab/` object versions safe from everything but the lifecycle rules in an Amazon S3 bucket that an organization supplies as storage for the Enterprise Frontier Safeguards (EFS) beta. One is that versioning remains turned on. The other is that the bucket policy retains a statement refusing `s3:DeleteObjectVersion` under that prefix to all people and all roles, with no exemption for Anthropic. That statement is named `NobodyHardDeletesSlabVersions`.